**Campers comparing dates with friends**

A campsite booking bot on Claude Haiku 5.5 often waits while a guest texts the group about dates. Its developer has read about refreshing stored context during idle moments and wonders whether to build that.

Such refreshes are keep-alive requests for the Claude API's 5-minute prompt cache. Mechanically they work: a `max_tokens: 0` request refreshed the Haiku 5.5 cache in a separate Anthropic test. The price is the obstacle. Haiku 5.5 reads the cache at 0.1x the input price, against 0.05x on Claude Opus 5.5 and Claude Sonnet 5.5, so by list prices each keep-alive costs twice as much relative to the input price.

Haiku 5.5 follows the any-model rules instead: 5-minute default for turns seconds apart or when gaps over an hour are common, and the 1-hour duration once about 1 gap in 20 falls between 5 minutes and an hour with few running longer.